**What security concerns does Anthropic treat as specific to agentic systems?**

Anthropic's "Zero Trust for AI agents" guide, published May 27, 2026 for security and risk leaders, has a part devoted to considerations unique to agentic systems. The ones it lists include tool access, autonomous decision-making, context persistence, and multi-agent coordination. The first two match the autonomy Anthropic attributes to agents, which can interpret goals, select tools, and execute multi-step operations. The guide covers these considerations alongside the current threat landscape for agents and a tiered Zero Trust framework for enterprise deployments.